**Moving a verdict server to a new domain: retype the credentials**

Plan to have all custom header values available when pointing Claude Enterprise Inference hooks at a different address for the AI security server, the service that gives allow or deny verdicts. None of the saved values carry over, and each one has to be entered again. The wipe is deliberate: it stops credentials from reaching a destination they weren't entered for. It is triggered by a change to the **Endpoint URL**.